Surveys are how a grocery-delivery startup currently finds out whether its engineers use Claude Code, and few people answer them. The same developer who runs the surveys is also asked to arrange a notice whenever action is taken against one of the organization's user profiles.

These are two jobs, and Claude Platform has a separate tool for each.

The Claude Code Analytics API replaces the surveys. It is for monitoring Claude Code adoption and developer productivity, so the figures can be retrieved in code.

Organization webhooks handle the second request. The developer registers a webhook endpoint, an address that the startup runs, and it receives events about enforcement actions on the organization's user profiles.

Neither is the tool for spending figures. An organization's usage and costs are tracked with the Usage and Cost Analytics API, which is in beta.